**I assumed the Claude Messages API was just one question in, one answer out. Is there really more to learn?**

There is. A single question is only the starting point, as in this Ruby SDK call:

```ruby
require "anthropic"

client = Anthropic::Client.new

message = client.messages.create(
  model: Anthropic::Model::CLAUDE_OPUS_5_6,
  max_tokens: 1000,
  messages: [
    {
      role: "user",
      content: "What should I search for to find the latest developments in renewable energy?"
    }
  ]
)
```

Beyond that one-shot request, the core Messages API patterns on Claude Platform include multi-turn conversations (exchanges that span several messages), system prompts (instructions that frame how Claude responds), and stop reasons (the indication of why a response ended). Those three are not the whole list, since there are other core patterns too. The "Using the Messages API" guide teaches them, and they appear in every Claude integration.